**Anatomy of a skill**

`SKILL.md` is the one file that every Claude skill must have, according to the skill-creator guide in the plugin-dev plugin (anthropics/claude-plugins-official). It holds required YAML frontmatter, with required `name` and `description` fields, and required Markdown instructions. Bundled resources are optional and go in three directories.

```
skill-name/
├── SKILL.md (required)
│   ├── YAML frontmatter metadata (required)
│   │   ├── name: (required)
│   │   └── description: (required)
│   └── Markdown instructions (required)
└── Bundled Resources (optional)
    ├── scripts/          - Executable code (Python/Bash/etc.)
    ├── references/       - Documentation intended to be loaded into context as needed
    └── assets/           - Files used in output (templates, icons, fonts, etc.)
```